A webinar team's engineer must place each new Zoom video in two spots: the events channel and a monthly highlights playlist. He also needs to see and clear what each one holds.

The Zoom Video Management API offers parallel paths for the two containers. The Zoom plugin, a partner-built Claude plugin in Anthropic's knowledge-work-plugins repository, lists all six operations under the Videos tag:

```
GET    /video_management/channels/{channelId}/videos     # ListChannelVideos
POST   /video_management/channels/{channelId}/videos     # AddChannelVideos
DELETE /video_management/channels/{channelId}/videos     # DeleteChannelVideos
GET    /video_management/playlists/{playlistId}/videos   # ListPlaylistVideos
POST   /video_management/playlists/{playlistId}/videos   # AddPlaylistVideos
DELETE /video_management/playlists/{playlistId}/videos   # DeletePlaylistVideos
```

On either path, GET lists the videos, POST adds videos and DELETE deletes them. A channel's videos are reached through `{channelId}` and a playlist's through `{playlistId}`, so the engineer would use `AddChannelVideos` for the events channel and `AddPlaylistVideos` for the highlights playlist.